**Where the version goes and where the name goes**

Two similar-looking strings appear when shell command requests are enabled in a Claude API call, and they belong in different fields. The dated string, currently `bash_20250124`, states the tool version and goes in `type`. The plain word `bash` goes in `name`, which accepts nothing else. In the Anthropic Python SDK the argument reads:

```python
tools=[{"type": "bash_20250124", "name": "bash"}]
```

Both keys are mandatory in a definition of the bash tool, through which Claude asks an application to run commands.